A colleague on leave handed an aquarium's developer a half-finished checklist for updating, without downtime, the link between Claude and the feeding-schedule system. The order of the items is unclear.

The no-gap change for a Claude Enterprise MCP tunnel on one Docker Compose host overlaps two Compose projects. Once its four conditions hold, it has five steps, all run in one shell in the install's deployment directory:

1. Edit the files in `config/`, unless that's already done.
2. Start the new project's `mcp-proxy`.
3. Start the new project's `tunnel-client`.
4. Test the new project with tool calls from Claude.
5. Stop the first project.

Steps 2–4 each end in a check; after a failure she removes the new project and undoes or corrects the edit immediately. If the change involves new images, she begins at the "Upgrade to a new release" procedure, which sets them first.